**New error codes in 2.19.0**

*Updating my error handler. What error codes came with Anthropic Python SDK 2.19.0, and where does each appear?*

Version 2.19.0 (2026-12-09) added several. Three were tied to specific operations: `compliance_api_in_use` for compliance settings updates, `baa_confirmation_required` for workspace create and update, and `inference_geo_required` for messages. The release also added `linked_billing_required`, plus a pair for media, `media_download_failed` and `media_processing_failed`. Finally, it added error codes for JSON value limits and document text limits. If your handler is organized by call, put `inference_geo_required` with messages, `baa_confirmation_required` with the code that creates or updates workspaces, and `compliance_api_in_use` with the code that updates compliance settings.